A coding instructor named Wen is preparing a lesson on how agents cope with thin bug reports. She is looking for an example where the report alone does not give away the fix.

`issue_42.json` fits her lesson. It belongs to the orchestrate example data (`managed_agents/example_data/orchestrate`) in the anthropics/claude-cookbooks repository, a mock maintainer workflow used by the Claude Managed Agents cookbook `CMA_orchestrate_issue_to_pr.py`. The file is a Unicode bug report, and its example is `Café Culture` turning into `caf-culture`, with the accented letter lost.

The report is vague enough that the agent has to read code. Wen can show her class the issue first and then the files bundled with it: `src/url_utils.py`, `src/blog.py` and `tests/test_urls.py`, which hold the buggy `slugify()` function and the failing tests that catch it.